**SSH connects fine, but Claude Desktop then says it couldn't install Claude Code on the host. How do I find the real cause?**

Select **View details** on the error card. After SSH connects, Claude Desktop has to place and start the remote server and the engine on the host, and the details identify what failed. Look for a code in square brackets, such as `[SFTP_UNAVAILABLE]` or `[ENOSPC]`, or go by how the message starts, such as `Unsupported remote platform`.

The card title may be generic. Causes that have no card of their own show up under `Couldn't copy Claude Code to <host>` or `Couldn't install Claude Code on <host>`, so the code or message opening is what to match. Earlier versions of Claude Desktop can word a message differently.